To navigate pages, interact with elements, capture screenshots or extract information from websites, an AI assistant such as Claude can work through a link between Model Context Protocol (MCP) clients and browser automation. A Chrome DevTools extension is the means by which the assistant controls the browser. The tool that its Claude marketplace listing presents as this bridge is Kapture, listed under the full name Kapture Browser Automation.